A help-desk technician at a school district has gone through the settings, and staff still see an error claiming the phone feature is disabled. She wants a controlled test that uses accounts she can trust.

For the "Zoom Phone Has Not Been Enabled" error (codes `2013`/`2031`), the Zoom plugin's phone reference recommends re-testing with one known-good licensed admin and one known-good licensed user. The Zoom plugin is a partner-built Claude plugin in the anthropics/knowledge-work-plugins repository. This re-test is the last step of the answer pattern. It follows the checks that `account_id` is in the Server-to-Server token request and the token is from the expected account, that target users have Zoom Phone entitlement, and that the caller has permission for account-level Phone resources. The technician picks one admin and one ordinary user whose licenses she has confirmed, and repeats the failing request with each.